# Design note: why our help-site agent uses browser use

**Goal.** We want Claude to move through a help site whose pages build their content with JavaScript, search it, and follow links to an answer.

**Decision.** We chose the Claude Platform browser use tool, which lets Claude navigate, read, and interact with pages in a browser that our application runs. Our task never leaves the web and requires acting on pages, and both that and JavaScript-built content are cases the tool is meant for.

**Rejected: web fetch and web search.** These server tools are run by the API and would spare us from operating a browser, which makes them lighter. They suit reading a page we can point Claude to, or finding sources on the web. Our agent has to act on the site.

**Rejected: computer use.** That tool is for tasks needing an entire desktop, and it works purely from screenshots and coordinates. Browser use offers screenshots and viewport coordinates too, but also exposes page structure: the accessibility tree, elements, forms, and tabs.

**What structure buys us.** Calling the `read_page` member tool with `{"filter": "interactive"}` yields text where each element has a reference:

```text
link "Getting started" [ref_2]
textbox "Search docs" [ref_3]
button "Search" [ref_4]
```

Claude can click `ref_2` directly, skipping the step of locating the link in a screenshot.

**Portability.** The tool is stable on Microsoft Foundry, Claude Platform on AWS, Amazon Bedrock (bedrock-runtime included), Claude Models on Google Cloud (Google managed or Anthropic managed), and the Claude API.